**An untrusted folder in a self-hosted runner's log**

A Claude Code self-hosted runner can write to its log that a folder is untrusted, using the text `This folder is not trusted, so`. The place where it shows up is the runner's log. Two subjects bear on it: MCP servers (servers that use MCP, an open standard), and the flag called `--trust-workspace`.